Access to a page's accessibility tree, elements, forms, and tabs lets Claude work from structure as well as from an image. On Claude Platform, the tool that offers this structural route together with screenshots and viewport coordinates is the browser use tool. A job that spans an entire desktop calls for a different choice, the computer use tool, where screenshots and coordinates are all that Claude has to go on.